**`oversized_image`: two values, one decision**

`oversized_image` is the key inside `transformations`, an optional field on an image content block in a Claude Messages API request. It determines how the API treats an image that is larger than the model's image limits allow. The value `"downsize"` lets Claude shrink the image automatically, and it applies whenever the field is left out. The value `"error"` makes the API refuse the request and perform no resize.

```json
"transformations": { "oversized_image": "error" }
```